**Q: I'm drafting a runbook for connecting Azure managed identities to the Claude API. The last step is "complete the Connect workload wizard," correct?**

Add one more step. In the Claude Console, the wizard's **Microsoft Entra** tile creates the federation issuer with `max_jwt_lifetime_seconds` set to `7500`, and it has no field for changing that value during creation. Managed identity tokens can carry up to 24 hours between `iat` and `exp`, so these workloads need `86400`.

After the wizard finishes, open the **Issuers** tab on the Workload identity page (`platform.claude.com/keys/workload-identity`), edit the issuer, and raise the value to `86400`. Updating the issuer through the Admin API works too.

Note the trade-off in your runbook: the higher limit keeps a leaked Entra token exchangeable for longer.